**The lead is fixed**

The lead of a Claude Code agent team is the main session, and it remains the lead for its lifetime. Its job is to coordinate work, assign tasks, and synthesize results from teammates, the other Claude Code instances in the team. You can't promote a teammate to lead, and you can't transfer leadership. Agent teams are experimental, and the fixed lead is among their current limitations.